# How to add a "branch from here" button with the Claude Agent SDK (Python)

Many chat interfaces let a user pick an earlier message and take the conversation somewhere else from that spot. With `claude-agent-sdk` 0.1.51 or later, this takes three steps.

**1. Show the conversation.** `get_session_messages()` reads a stored session back for display. The agent is not spawned for this. Every returned message has a `uuid`, so keep it next to the rendered message.

**2. Fork at the chosen message.** Called without a cut-off, `fork_session()` produces a new session whose messages match the original's full history; you can verify this by comparing the lengths of `get_session_messages()` for both IDs. For a partial copy, supply `up_to_message_id`. The cut is inclusive: the message you name is the last one that the fork keeps.

```python
from claude_agent_sdk import fork_session, get_session_messages

def branch_from(session_id: str, i: int, project_dir: str) -> str:
    messages = get_session_messages(session_id, directory=project_dir)
    fork = fork_session(
        session_id,
        directory=project_dir,
        up_to_message_id=messages[i].uuid,
    )
    return fork.session_id
```

In this function, `i` is the position of the message that the user clicked, and `project_dir` is the project directory that holds the session.

**3. Bring the branch to life.** At this point the fork exists only as a transcript on disk, and no agent turn has happened. When the user types a prompt in the new branch, build a `ClaudeAgentOptions` whose `resume` value is the ID that `branch_from()` returned and pass it to `query()`. The agent reads in the forked messages and continues after the last one.